**`always_allow` and the Bedrock memory toolset**

`always_allow` is the permission policy that the memory toolset, `memory_toolset_20261030`, receives by default in Claude Managed Agents on Amazon Bedrock (beta). Under it the agent writes memories and deletes them without asking for your approval. The default applies when the toolset's `default_config` sets no policy. You add this toolset to the agent's tools to use a memory store, because Bedrock doesn't mount a store as a directory.